**Our `auto` tools almost never pause, so can I skip the approval handler?**

*Running Claude Managed Agents with tools set to `auto`. I'd like to delete the code that deals with approvals and keep it only for the agents that use `always_ask`. Safe?*

Keep the handler. A tool call can pause for approval in two situations: under `always_ask`, and under `auto` when the server reached no determination about the call. In either case your application replies with a `user.tool_confirmation` event, posted to `POST /v1/sessions/{id}/events`. That single event type covers both verdicts: it approves the call or it denies it. A session blocked on the confirmation sits idle with `stop_reason: requires_action`, so an app without the handler would leave those `auto` pauses unanswered.